**Decision guide: stopping Claude Desktop from handling browser work through Claude in Chrome**

Claude in Chrome is an extension that allows Claude to read, click, and navigate websites on a user's behalf. Anyone with both this extension and Claude Desktop installed has the option to begin a task in the desktop app and have it carry out work in the browser, with no need to change windows. Admins who want to disable that option for members of their organization have two ways to do it.

**Option A: turn the extension off entirely.**
This route uses organization settings, where Team and Enterprise owners manage Claude in Chrome.

1. Sign in to Claude with your Owner account.
2. Go to Organization settings > Claude in Chrome at claude.ai/admin-settings/browser-extension.
3. Toggle the extension off.

Pick this option when you are content for the whole organization to lose Claude in Chrome, because the toggle disables the extension for everyone.

**Option B: edit your Enterprise configuration.**
Disable this setting there:

```
isLocalDevMcpEnabled
```

Pick this option when you have an Enterprise configuration and prefer not to toggle the extension off.

**A related feature to keep distinct:** Claude Cowork has a browser built into the Claude Desktop app that doesn't require the extension. It is on by default on Enterprise plans and is managed from Organization settings > Capabilities, a different page from the Claude in Chrome settings.